**What fields does an MCP prompt definition have? I'm writing my first server and want to see the shape clients receive.**

When a client calls `prompts/list` on a Model Context Protocol server, each prompt (a reusable template) comes back as a definition with a `name`, a `title`, a `description` and an `arguments` array. Here is a shortened vacation-planning example:

```json
{
  "name": "plan-vacation",
  "title": "Plan a vacation",
  "description": "Guide through vacation planning process",
  "arguments": [
    {
      "name": "origin",
      "description": "City to depart from",
      "required": true
    },
    {
      "name": "budget",
      "description": "Total budget in USD",
      "required": false
    }
  ]
}
```

The entries in `arguments` carry a `name`, a `description` and, optionally, `required`. In this definition `origin` must be supplied and `budget` may be skipped. There is no type field, because argument values are all sent as strings.